**Q: I break out of my Ruby event loop whenever a Claude Managed Agents session goes idle. Idle means done, doesn't it?**

Not always. A `:"session.status_idle"` event has a `stop_reason`, and a stop reason type of `:requires_action` says that the session is waiting on you, for example for a tool confirmation. Stay on the stream in that case, and exit for any other stop reason:

```ruby
client.beta.sessions.events.stream_events(session.id).each do |event|
  case event.type
  in :"session.status_idle"
    break unless event.stop_reason.type == :requires_action
  else
    # handle other event types
  end
end
```

The idle branch isn't where you answer paused calls. Send each `user.tool_confirmation` when you handle the call's own tool-use event, the one whose `evaluated_permission` is `:ask`.